**Troubleshooting: details are missing after a memory import into Claude**

*Symptom.* You pasted text from another AI provider into Claude's import flow and clicked "Add to memory," but some of what you pasted isn't in Claude's memory. This entry covers the new memory experience on the web and Claude Desktop.

*Confirm what was saved.* Updated memory shows up shortly after an import finishes. Go to Settings > Your Claude and select "Open" next to Claude's memory (Settings > Memory in the older Settings layout) to read the saved entries. That view leaves out Claude Duet's working notes, which are removed by deleting your Claude Duet data. A second check is the "See what Claude learned about you" button, which opens a fresh conversation with the prompt "I updated my memory. What did you learn about me?"

*Cause 1: extraction.* Claude extracts the key information from the pasted text and stores it as separate entries, so what you see in the memory panel is what was extracted.

*Cause 2: work focus.* Claude's memory is designed around work-related topics, which makes Claude more effective as a collaborator. Imported personal details with no connection to work may not be retained.

*Cause 3: feature maturity.* Memory imports are experimental and in active development. At this stage Claude may not always succeed in incorporating imported memories.

*Fix.* Add the missing item directly. With Claude's memory open in Settings > Your Claude (or Settings > Memory in the older layout), type the information into the "Tell Claude what to change" box. Asking Claude in a chat to add it is the other route.